**Organization controls on connector tools in Claude Code**

Organization controls on connector tools are per-tool settings, `ask` or `blocked`, that an organization applies to claude.ai connectors (MCP servers from claude.ai). Claude Code reads them at startup and enforces them locally, with one exception: the Claude desktop app's local and SSH sessions. In sessions where Claude Code fetches connectors itself (terminal, VS Code, JetBrains and Agent SDK), this command shows the setting on each tool of a connector:

```
/mcp
```